A platform engineer looks after a team that reaches Claude through Claude Platform on AWS. Claude Code 2.1.354 added Opus 5.6 and Sonnet 5.6, but her account doesn't have them yet, and her list of allowed models doesn't include them either. She wants to know which model her developers will get after updating.

Two changes in Claude Code 2.1.354 cover her case. On Claude Platform on AWS, Claude Models on Google Cloud (Anthropic managed) and Amazon Bedrock (Mantle), Claude Code was changed to switch to an older Opus or Sonnet when the account lacks the new one.

The second change concerns the `enforceAvailableModels` setting and its list of allowed models. When the list allows the previous default model but not the new one, Claude Code keeps the previous default. Before this version, it took the first entry in the list.